**Advice column: "I asked for a date fix and got a framework"**

*Our agent runs Claude Fable 5 at `xhigh`. I asked it to correct a timezone bug in one report function. It fixed the bug, renamed things nearby, added a helper class and wrapped internal calls in checks. What should I change?*

Look at two things: the effort setting and the prompt.

Effort is the main control on Claude Fable 5 for balancing intelligence, latency and cost. `xhigh` is meant for your most capability-sensitive workloads, `high` is the default for most tasks, and routine work belongs at `medium` or `low`. Higher settings often bring excellent verification behavior, sophisticated reasoning and the most rigorous output, but on routine work Claude Fable 5 can gather more context and deliberate longer than the job requires.

If you keep effort high, limit the scope in the prompt:

```text
Don't add features, refactor, or introduce abstractions beyond what the task requires. A bug fix doesn't need surrounding cleanup and a one-shot operation usually doesn't need a helper. Don't design for hypothetical future requirements: do the simplest thing that works well. Avoid premature abstraction and half-finished implementations.
```

That covers the renaming and the helper class. The extra checks need a few more lines:

```text
Don't add error handling, fallbacks, or validation for scenarios that cannot happen. Trust internal code and framework guarantees. Only validate at system boundaries (user input, external APIs). Don't use feature flags or backwards-compatibility shims when you can just change the code.
```

These lines still allow validation. A system boundary is a point where outside data enters, so a date typed by a user or returned by an external API is still checked. A date passed between two of your own functions is trusted.